**`transparency_log_leaf_index: 0` on my first event. Off-by-one, or normal? And what is it for?**

Normal: the index is zero-based. An Access Transparency event on the Activity Feed carries `transparency_log_leaf_index`, which gives the event's position in your organization's transparency log (beta), so `0` refers to the first leaf, or entry. The field tells you where to look and nothing more. It is a pointer rather than a proof, and its presence does not establish that the event was committed to the log. For that you need an inclusion proof, which shows the event is present at its position under a signed checkpoint. Always verify inclusion before you treat an event as committed.